A quote of the current AI policy, a description of the gap and a draft of suggested language are what a reviewer is meant to receive for each gap, along with flags on use cases not yet added to the registry. To produce them, Claude is instructed to go through output files dated since the previous sweep, pull out the practices they approved and compare those with the policy commitments and the use case registry. This procedure is the sweep mode of the policy-monitor skill in Anthropic's claude-for-legal repository.